On the help desk, Fatima gets a ticket: a developer switched to a model that the company's check normally stops, and nothing intervened. She needs to find out what broke.

The check is a PreModelSwitch hook, which Claude Code runs before a requested model switch and which can block it or ask for confirmation. If the managed plugin carrying the hook fails to load, its hooks don't run. On the developer's machine, the steps are:

1. Run `/plugin` in the session and open the **Errors** tab.
2. If nothing is listed there, start a new session from the shell with `claude --debug`, switch to a different model, and read the debug log.
3. Once the plugin is fixed, or a plugin update brings the admin's fix to the machine, run `/reload-plugins` in the session to get its hooks running.